**`/mnt/session/outputs/`**

`/mnt/session/outputs/` is the container directory whose contents are persisted in Claude Managed Agents. Anything the agent writes there is kept and surfaced through the Files API, a beta feature, with `scope_id=<session_id>`. Files that the agent writes anywhere else in the container are not persisted, so a deliverable such as `report.html` belongs in this directory.